A ticketing startup's seat-finder bot answers without a reasoning step. The company is weighing cloud offers and asks its developer whether that behavior limits the choice of provider, or whether it counts as a beta capability anywhere.

Turning off thinking is stable on each of these platforms: the Claude API, Amazon Bedrock, Amazon Bedrock (bedrock-runtime), Claude Platform on AWS, Claude Models on Google Cloud in both the Anthropic managed and Google managed forms, and Microsoft Foundry. The model rules are identical across them: `between_tools` for Claude Sonnet 5.5, `disabled` for Claude Haiku 5.5 and Claude Opus 5, each at `high` effort or lower. The bot's thinking setting therefore depends on the model it uses rather than on the platform. The feature is also eligible for ZDR (zero data retention), with restrictions that apply to Covered Models.